**Why the first long-horizon agent session wrote zero code**

Zero code came out of the first agent session when the long-horizon coding agent demo (`anthropics/riv2025-long-horizon-coding-agent-demo`) was deployed to a new AWS account. Its LEARNINGS.md traces this primarily to denied `InvokeModel` calls, which nobody saw because the execution role also lacked CloudWatch Logs permissions. Access was denied because `us.anthropic.claude-opus-4-6-v1`, the default model, is a Bedrock cross-region inference profile prefixed `us.anthropic.*`. That prefix falls outside `arn:aws:bedrock:<REGION>::foundation-model/anthropic.*`, the only pattern permitted by the CDK-generated `AgentCoreBedrockInvokePolicy`.